**Are memory stores HIPAA eligible? And if not, does turning memory off make the rest of Managed Agents eligible?**

The answer to both is no. Memory stores, the beta feature that gives Claude Managed Agents persistent memory across sessions, are not eligible for HIPAA. That status isn't particular to memory: it applies to all Managed Agents sub-features, so a session with no store attached is equally ineligible.

Don't confuse this with the zero data retention (ZDR) status. Managed Agents is not eligible for ZDR either, but ZDR has an exception for self-hosted Managed Agents under Legacy ZDR. That exception concerns ZDR only. The endpoints these statuses apply to are `/v1/agents`, `/v1/sessions` and `/v1/environments`.